Logging a self-hosted Claude Managed Agents server in to HashiCorp Vault with AppRole takes a role ID and a file that contains that role's `secret_id`. Give the ID in `secret_store.approle.role_id` (`CMA_SECRET_STORE__APPROLE__ROLE_ID`) and the file's path in `secret_store.approle.secret_id_file` (`CMA_SECRET_STORE__APPROLE__SECRET_ID_FILE`). If Vault mounts AppRole somewhere other than `approle`, set `secret_store.approle.mount_path` as well. These settings apply only with `secret_store.type: hashicorp_vault`.

```yaml
secret_store:
  type: hashicorp_vault
  prefix: cma/
  address: https://vault.example.com
  approle:
    role_id: my-role-id
    secret_id_file: /etc/cma/vault-secret-id
```